**Limiting the inference geos a Workspace permits**

By default, a Workspace created with the Claude API allows all inference geos, a state written as the string `"unrestricted"`. Narrowing that means supplying a list of specific geos instead, chosen from `"global"` and `"us"`. With a list, the Workspace's `default_inference_geo` has to be one of the listed values; since it defaults to `"global"`, a list holding only `"us"` is paired with a `"us"` default. The setting that accepts either the string or the list is `allowed_inference_geos`, inside `data_residency` on `POST /v1/organizations/workspaces`.

```json
{
  "name": "US Inference",
  "data_residency": {
    "allowed_inference_geos": ["us"],
    "default_inference_geo": "us"
  }
}
```